**On-call runbook: cache-read alert on a streaming chat service**

*Alert.* `usage.cache_read_input_tokens` has gone to zero on follow-up turns of a Python service that streams Claude API responses with prompt caching enabled.

*What the alert can and cannot say.* The latency and cost benefits of prompt caching depend on the prompt's beginning being byte-for-byte the same as that of a recent request. A broken match shows up as this zero, and the number does not name the part of the request that changed. Cache diagnostics, which compares consecutive requests, provides that information.

*Step 1: confirm that the chain is intact.* The first request of a conversation should contain `"diagnostics": {"previous_message_id": null}`, which opts in when there is nothing to compare yet. Each request after it should set `previous_message_id` to the `id` of the response immediately before.

*Step 2: look in the right event.* For streamed responses, the API puts the entire `diagnostics` field on `message_start`. With the Python SDK, where `stream` comes from `client.beta.messages.stream(...)`, finish the text loop and then read the final message:

```python
for text in stream.text_stream:
    print(text, end="", flush=True)
r2 = stream.get_final_message()
diagnostics = r2.diagnostics
```

*Step 3: record both fields.* Write the `diagnostics` value and `usage.cache_read_input_tokens` into the ticket for each affected turn. The diagnostics comparison concerns the structure of the two requests and is independent of whether the cache hit, so the usage count is still needed to see what was read from the cache.